A technician copied a paralegal's Claude Desktop on third-party (3P) data to a new Windows PC while logged in under his own admin account, so the files now belong to him. Before handing the PC over, he makes the paralegal the owner of the copied files, with read and write access. No other user account gets access to the application-data directory, the user's Claude files folder, `~/.claude/`, or `~/.claude.json`. On Windows, SYSTEM and the Administrators group keep their access.

The paralegal then launches Claude Desktop and sees a sign-in prompt. That is expected: users who sign in to get their configuration from a bootstrap server or the Enterprise Admin Console are asked for that sign-in once after the copy. She then confirms that her chats, tasks, Code sessions, and projects appear.